Imagine an agent asked to click through a web form, which begins by installing a different release of its automation library. In the Anthropic-managed container of a Claude Managed Agents (beta) `cloud` environment, that step is a mistake, since the new release looks for a browser build the container lacks. The container holds Chromium only, without Firefox or WebKit. The tool to reach for is the pre-installed Playwright, which is already available to both Node.js code and Python code.